Theo, an operations analyst, was working in a claude.ai chat with a plugin a colleague had shared. When one of the plugin's files was about to be sent, he got a prompt asking whether to go ahead, and he wondered what had triggered it.

The Claude Code 2.1.323 changelog lists this change. Both claude.ai chats and Cowork tasks now check a plugin file for secret keys before sending it. If the file may hold one, they ask first.

The prompt Theo saw means the check found something in that file that may be a secret key; the condition is that it may hold one, not that it certainly does. The same check and the same question apply if he uses the plugin in a Cowork task.